**Q: Moving a batch job from a workspace API key to federation. Whose rate limit will it draw on, and where will its usage land?**

Both follow the workspace. A token minted through Workload Identity Federation, Anthropic's way of authenticating workloads to the Claude API with tokens from your own identity provider, is scoped to one workspace. It follows that workspace's rate limits and usage attribution, the same as an API key does.

If the federated token is scoped to the workspace that your old key belonged to, the job stays under the same limits and its usage is attributed to the same place. Scope the token to a different workspace, and that workspace's limits and attribution apply.